**How many hosts joined or left an environment's allowlist**

Edits to an environment's host allowlist appear as counts in the Claude Compliance API feed at `GET /v1/compliance/activities`. If one side of the change used a networking mode with no allowlist, that side's total is unset, and so are both the added and removed figures. The totals are named `previous_num_allowed_hosts` and `current_num_allowed_hosts`, while the differences are `num_added_hosts` and `num_removed_hosts`. They belong to the entry with `type` `network` in the `updates` array of an `environment_updated` activity.